Before approving a teammate's script that installs packages whenever a repository is added during a Claude Code session, a platform administrator named Olu has two questions. Will sandboxed tools already have the new folder by then, and does the script itself run inside the sandbox?

The script uses DirectoryAdded, the Claude Code hook event that runs after `/add-dir` or an SDK client's `register_repo_root` control request adds a working directory mid-session. On timing, Claude Code refreshes sandbox and permission state first and fires the event afterward, so sandboxed tools can see the new directory at the moment the hook starts.

On confinement, the answer is no. The hook's commands run unsandboxed. Olu should therefore review the install script knowing that the sandbox applied to tools does not apply to it.